**Q: Env vars, saved logins, cloud settings: how can I tell which credential `ant` actually picked?**

Run `ant auth status`. The `ant` CLI for the Claude API checks its credential sources in a fixed order and takes the first match, and this command reports which source won. It also shows the active workspace.

```sh
ant auth status
```

Those two pieces of output cover two common puzzles. If the winning source is `ANTHROPIC_API_KEY` or `ANTHROPIC_AUTH_TOKEN` when you expected your login profile, a leftover variable is overriding the profile and should be unset. If the workspace differs from the one where you created an agent or file, that explains why the resource isn't visible.

The command only reports status, so don't use its exit code as a health check in scripts.